**Where the comparison columns went**

Priya, a QA engineer, is used to a results table showing how her team's Claude Code plugin scored with and without being loaded. A teammate pastes a table into chat that has different headings and no difference column, and she wonders whether something broke.

The table is normal. A standard `claude plugin eval` run (Claude Code v2.1.269 or later) has two arms, meaning one set of runs with the plugin and one without. Its summary shows `WITH`, `W/OUT`, and `Δ`, the difference between them. The teammate ran only one arm:

```bash
claude plugin eval . --case first-case --runs 1 --ablation none
```

With a single arm, the table shows `SCORE` and `PASS%` in place of those three columns. That result also came from one run, which is noisy, so Priya should ask for confirmation at the default three runs.